**How to send a message to a Claude Managed Agents session and print the reply in Go**

These steps use the beta Managed Agents API of the Anthropic Go SDK and assume that `session` already exists.

**1. Open the SSE stream.** This comes first, because events that occur before the stream opens are not delivered on it.

```go
stream := client.Beta.Sessions.Events.StreamEvents(ctx, session.ID, anthropic.BetaSessionEventStreamParams{})
defer stream.Close()
```

**2. Send the message.** `Send` accepts a slice of events. A user message is the `OfUserMessage` variant, and its `Content` slice holds blocks, here a single `OfText` block.

```go
if _, err := client.Beta.Sessions.Events.Send(ctx, session.ID, anthropic.BetaSessionEventSendParams{
    Events: []anthropic.BetaManagedAgentsEventParamsUnion{{
        OfUserMessage: &anthropic.BetaManagedAgentsUserMessageEventParams{
            Content: []anthropic.BetaManagedAgentsUserMessageEventParamsContentUnion{{
                OfText: &anthropic.BetaManagedAgentsTextBlockParam{
                    Text: "Summarize the repo README",
                },
            }},
        },
    }},
}); err != nil {
    panic(err)
}
```

**3. Show the output.** Inside the `for stream.Next()` loop, switch on the type of the current event.

```go
switch event := stream.Current().AsAny().(type) {
case anthropic.BetaManagedAgentsAgentMessageEvent:
    for _, block := range event.Content {
        fmt.Print(block.Text)
    }
case anthropic.BetaManagedAgentsAgentToolUseEvent:
    fmt.Printf("\n[Using tool: %s]\n", event.Name)
}
```

What the agent writes arrives in an agent message event, whose `Content` is a list of blocks; the words are in each block's `Text` field. A tool use event tells you which tool the agent is using through its `Name` field, which this example prints as a progress line between passages of text. The same loop is where exit conditions and tool confirmations are added.